`sourcing-output/bid-comparison.html` is the file in which the supplier-quote-request skill of Claude for Manufacturing saves its comparison of supplier bids. The page is internal. It is a single file, saved over the one from the last run, and its title carries the event reference. The skill has Claude's reply name that path. When there is no way to write a file, the whole comparison is printed in the reply, in the same order as the page.